A database maintenance agent runs both during office hours, when an administrator is watching, and overnight, when nobody is. Its Go developer has to settle what happens when the agent pauses on a tool call and wants a decision.

With Claude Managed Agents, that logic is the developer's to write. A typical shape with the Go SDK's beta types is `approve(e anthropic.BetaManagedAgentsStreamSessionEventsUnion) bool`, which asks a person or applies a rule of the developer's own. The safe pattern starts at deny, moves to allow only on approval, and denies when unattended:

```go
current := stream.Current()
if current.EvaluatedPermission == anthropic.BetaManagedAgentsAgentEvaluatedPermissionAsk {
    result := anthropic.BetaManagedAgentsUserToolConfirmationEventParamsResultDeny
    if approve(current) {
        result = anthropic.BetaManagedAgentsUserToolConfirmationEventParamsResultAllow
    }
    // send result in an OfUserToolConfirmation event with ToolUseID: current.ID
}
```

By day, `approve` prompts the administrator. Overnight it returns false, so `result` keeps its starting value and the paused call is denied.